# How to add a skill to one package in Claude Code

A skill in Claude Code is a set of instructions in a `SKILL.md` file that loads on demand, when Claude determines that it is relevant. Any subdirectory of a repository can define skills for its own stack by keeping them in a `.claude/skills/` folder inside that subdirectory. These steps add a testing skill to the API package of a monorepo.

**1. Make the skill folder.**

```bash
mkdir -p packages/api/.claude/skills/api-testing
```

**2. Write `packages/api/.claude/skills/api-testing/SKILL.md`.** Frontmatter comes first, and the instructions follow in Markdown.

```markdown
---
name: api-testing
description: Testing patterns for the API package. Use when writing or modifying tests in packages/api/.
---

## Running tests

- All tests: `npm test`
- Watch mode: `npm test -- --watch`

## Patterns

- Use `supertest` for HTTP assertions, not raw fetch
- Always wrap database tests in a transaction that rolls back
```

**3. Commit the folder with the package's code.** Anyone who clones the repository then receives the skill. A monorepo can keep one set of skills for each package. A large codebase with a single tree keeps one set for each subsystem, for example in `src/db/.claude/skills/`.

**4. Repeat for other areas.** The frontend can describe its component conventions in `packages/web/.claude/skills/component-patterns/`. Claude can load the api-testing skill while it works on a file in `packages/api/`, and it can load component-patterns while it works on a file in `packages/web/`.